**Worked example: moving from SendGrid with the Knock plugin**

Consider a hypothetical team whose application sends email through SendGrid and also has some custom notification code. The team wants to move to Knock and adds the Knock plugin from the Claude plugin marketplace on claude.com. Besides its skills, the plugin includes an MCP connection named Knock, which connects to `mcp.knock.app`. The sequence below is one way the team might use three of the skills.

The team first needs to understand what it has. For this it turns to `knock-migrate-to-knock`, which investigates a codebase's existing messaging infrastructure and recommends how it maps to Knock. Both parts of the team's setup fall within the skill's stated uses, since SendGrid and custom notification code are named as migration starting points. The same list also includes Braze, Courier, Customer.io and Iterable.

With a recommended mapping in hand, the team uses `knock-setup`. That skill links Knock with the team's coding agent and handles the discovery and building of notification workflows. It also recommends how to trigger the workflows from the application.

Suppose the team then decides to send more than email. The `knock-notification-best-practices` skill applies here, because its guidelines on designing, writing and implementing effective notification systems span five channels: email, push, SMS, in-app and chat. The team can consult it for the emails carried over from SendGrid and for any push, SMS, in-app or chat notifications it adds.